**Worked example: monthly cohort retention**

An analyst wants to know how many users stay active after the month in which they first appeared. The cohort retention pattern in the `sql-queries` skill of Anthropic's data plugin answers this with two CTEs (named subqueries under `WITH`) and a grouped final query.

```sql
WITH cohorts AS (
    SELECT
        user_id,
        DATE_TRUNC('month', first_activity_date) as cohort_month
    FROM users
),
activity AS (
    SELECT
        user_id,
        DATE_TRUNC('month', activity_date) as activity_month
    FROM user_activity
)
SELECT
    c.cohort_month,
    COUNT(DISTINCT c.user_id) as cohort_size,
    COUNT(DISTINCT CASE
        WHEN a.activity_month = c.cohort_month THEN a.user_id
    END) as month_0,
    COUNT(DISTINCT CASE
        WHEN a.activity_month = c.cohort_month + INTERVAL '1 month' THEN a.user_id
    END) as month_1,
    COUNT(DISTINCT CASE
        WHEN a.activity_month = c.cohort_month + INTERVAL '3 months' THEN a.user_id
    END) as month_3
FROM cohorts c
LEFT JOIN activity a ON c.user_id = a.user_id
GROUP BY c.cohort_month
ORDER BY c.cohort_month;
```

Each user's cohort is the month of first activity. Monthly activity is attached with a `LEFT JOIN` on `user_id`, and every output row reports a cohort's size with its retained users in months 0, 1 and 3.

The staged layout echoes the skill's "CTEs for Readability" pattern, which chains commented, named CTEs in three steps. It defines a base population, calculates user-level metrics with a `LEFT JOIN` to events, `COUNT(DISTINCT ...)` and `SUM`, and aggregates to a summary that a short closing `SELECT` reads and orders.

An analyst on Databricks SQL can consult the skill's date functions for that dialect. Truncation is written `DATE_TRUNC('MONTH', created_at)` or `TRUNC(date_column, 'MM')`, and parts come from `YEAR(created_at)`, `MONTH(created_at)` and `DAYOFWEEK(created_at)`. Arithmetic uses `ADD_MONTHS(date_column, 1)`, `DATE_ADD(date_column, 7)` and `DATEDIFF(end_date, start_date)`, with the end date first. `CURRENT_DATE()` and `CURRENT_TIMESTAMP()` supply the current date and time.